`GET /v1/organizations/claude_code/managed_settings/configuration` is the Get Claude Code Managed Settings Configuration endpoint, part of the beta organization section of the Claude API. A request to it retrieves two things about an organization: its Claude Code managed settings mode and its RBAC Group order. The same path also accepts `POST`, which is the separate endpoint for changing those values.

```
GET /v1/organizations/claude_code/managed_settings/configuration
```